An escape-room company started its puzzle-drafting agent with a $10 allowance and then decided that the job was worth less. The agent has used $4 so far, and an attempt to set the allowance to exactly $4 fails.

Lowering is supported on Claude Managed Agents (beta): a session update can move the session budget down or up. The condition is that the new `max_list_cost` be strictly greater than the session's consumed list cost, meaning what it has used at public list rates. An equal or smaller value gets a 400 error: `budget.max_list_cost must be greater than the session's consumed list cost`. A $6 cap passes in Python, with `amount` written in cents:

```python
client.beta.sessions.update(
    session.id,
    budget={
        "type": "limit",
        "max_list_cost": {"amount": "600", "currency": "USD"},
    },
)
```

The consumed figure is reported on the session as `usage.list_cost`.